Giving 0 to refused or stopped attempts removed the larger models' measurable edge in Anthropic's research test. Against the 56.8% of Claude Sonnet 5.5 at `high` effort, Claude Opus 5.5 at `medium` (54.6%) differed by -2.2 points, 95% interval -7.6 to 3.2. Claude Fable 5.1 at `high` (57.0%) differed by 0.2, interval -5.5 to 5.9, and its `low` and `medium` settings got 54.7% and 56.6%. This is the 50-task scoring of the DeepResearch Bench II subset.